Scott Burns, President and CEO of Montgomery County Food Bank, used Claude to benchmark his organization, according to its Claude customer case study. He downloaded public Form 990 filings, the financial statements nonprofits publish, from local peers and similarly sized food banks across the country. Claude compared government funding against donor funding, pounds distributed, meals and fundraising efficiency. The benchmarking replaced work that would have gone to outside consultants and gave the board a view beyond year-over-year growth. Burns then ran the same comparison event by event.